**Letting a long test run finish in the background with Claude and Rust**

To acknowledge a lengthy test run now and deliver its output later, Rust code uses async tools on the Claude Messages API. The acknowledgment is `call.result("...").status(ToolResultBlockParamStatus::Running)`. The wait tool, with each wait capped at 600 seconds, joins the request through `.add_tool(WaitTool20261101::new().max_wait_seconds(600))`. For 10 retries, the client comes from `anthropic::ClientBuilder::from_env().max_retries(10).build()?`. One helper stays out of any result that needs `status`: `error_result()`, which adds `is_error`, a field that can't share a block with `status`.